"Everything through code, nothing by hand" is the rule at a warehouse robotics integrator, and a developer is writing the job that will keep the contents of Claude's Slack toolsets current. The plan assumes that each toolset accepts scripted edits.

Not all do. The toolsets are Claude Tag Bundles, named sets of access such as connectors, repositories, plugins, credentials and domains. The Claude Tag API, a beta offered to Claude Enterprise organizations only, can change parts of a Bundle, including instructions, GitHub repositories, plugins, credentials, and allowed and blocked domains. Some Bundles, however, are ones that the API can't change, and their contents are edited in claude.ai.

The job needs a manual path for those Bundles. The Claude Tag Bundle rules and limits identify which they are, so the developer can leave them out of the script and route their edits to claude.ai.